**Experienced with other APIs, so my plan is to bound a range by sending both `after_id` and `before_id`, and to build the cursors myself. OK on the Compliance API?**

Neither part of that plan is supported. Each request may set only one of `after_id` or `before_id`. Cursors and page tokens in the Compliance API are also opaque strings: take the value that a response gives you (`first_id`, `last_id`, or `next_page`) and send it back unchanged. Their internal format is not stable, so code that parses them will break without notice. If you want a bounded range of Activity Feed entries, use the `created_at` time window filters, such as `created_at.gte` and `created_at.lt`.